**A breakpoint budget worked through**

Take a Claude API message thread (beta) created with one cache breakpoint on `tools` and two on `system`, plus the top-level `cache_control`. Every continue request then starts at 4: three carried over from the create request and one for the top-level field. Four is the maximum for any request with `thread`, so no block in the new messages can be marked. Breakpoints on earlier stored messages would not have added to the total. Adding a fifth returns a 400 error whose code is `thread_unsupported_request`.